**Do prompt caching rates replace the batch discount, or combine with it?**

*We run overnight Claude jobs through the Batch API. I assumed we'd get either the batch discount or caching prices. Also, do cached tokens escape long-prompt pricing?*

The two combine. Prompt caching prices are multipliers on the base input token price, and they stack with other pricing modifiers, including the Batch API discount, long context pricing and data residency.

Cached tokens still count as part of the prompt, though. On a model priced by prompt length, both cache reads and cache writes add to the request's prompt length. Claude Haiku 5.5 is one such model: it has one set of rates for prompts up to 100,000 tokens and a higher set above that. Tokens read from cache count when determining which set applies.